Oskar, a computer science student, has put `gopls` on his machine for a Go assignment, yet Claude Code doesn't report any errors in the code it edits. He assumed the binary was enough.

He still needs the code intelligence plugin, which tells Claude Code the command that starts the language server and the file extensions it handles. In a terminal, he runs `claude` and enters the install command at its prompt. The TypeScript form looks like this:

```
/plugin install typescript-lsp@claude-plugins-official
```

Oskar replaces `typescript-lsp` with his language's plugin, `gopls-lsp`, so the command becomes `/plugin install gopls-lsp@claude-plugins-official`. In the panel that opens, he selects **Install for you (user scope)**. The install is done when `Plugin is now active.` appears.